**Remote Control and proxies in Claude Code 2.1.326**

Remote Control, a feature of Anthropic's Claude Code, changed how it connects through a proxy in version 2.1.326. Its requests now use a CONNECT tunnel, so a proxy that refuses CONNECT stops Remote Control with an error. The same version moved the session debug logs that Remote Control writes under `--verbose` to this folder:

```
~/.claude/child-logs/
```